The social-content-engine skill in Anthropic's Small Business plugin never stages email copy, on any path. Its email handoff has Claude present the approved subject, preheader and body inline, grouped by send date, so the owner can paste them into whatever they send from. The skill illustrates the grouping like this:

```
Jul 11 — "Your service plan renews Aug 1"
Aug 5  — "Two tune-up slots left this month"
```

Claude is told not to offer to send the email and not to build a Canva design for it.